To report why joining a session failed, an app can catch the error, branch on its `type` field and print its `reason` when the type is recognized. An unrecognized type falls through to a default branch that prints the entire error under "Join failed:". The partner-built Zoom plugin documents this as its error handling pattern for `client.join()` in the Zoom Video SDK for Web, shortened here to one known case.

```javascript
try {
  await client.join(topic, signature, userName, password);
} catch (error) {
  switch (error.type) {
    case 'INTERNAL_ERROR':
      console.error('Service unavailable:', error.reason);
      break;
    default:
      console.error('Join failed:', error);
  }
}
```